**Smoke-testing admin credentials against the Usage and Cost API**

*Before writing real code, what's a small request that exercises the usage endpoint, and which headers does it carry?*

The quick-start call works well: seven days of your organization's daily usage, defined by three query parameters and two headers.

```bash
curl "https://api.anthropic.com/v1/organizations/usage_report/messages?\
starting_at=2025-01-08T00:00:00Z&\
ending_at=2025-01-15T00:00:00Z&\
bucket_width=1d" \
  -H "anthropic-version: 2026-10-21" \
  -H "x-api-key: $ANTHROPIC_ADMIN_KEY"
```

`starting_at` and `ending_at` bound the week, and `bucket_width=1d` aggregates usage per day. The `anthropic-version` header is `2026-10-21`, and `x-api-key` carries the Admin API key stored in `$ANTHROPIC_ADMIN_KEY`. Claude's Usage and Cost API is a legacy API supported for Claude Console organizations, so if the real code is a new integration, build it on the beta Usage and Cost Analytics API.